**Our operators describe breakdowns in every way imaginable. If nobody types "seized" or "jam" in the record, does the morning plant pulse just miss a machine that's down?**

No. In the morning-plant-pulse skill of Anthropic's Claude for Manufacturing plugin, the compute engine `pulse_compute.py` builds its lockout list partly from words in plant records, such as *seized*, but that wording varies too much to rely on. The engine therefore writes one more line, called `down`, in the `lockout` section of `pulse_model.json`. That line names every other machine that is down and is not already on the lockout list, whatever its records say. The `lockout` section leads the Operations page and the reply on every run, in the words of the `safety:` lines the engine prints.